**Q: I figured grouping by `actor` would give me totals per API key, but my keys' numbers look low. What am I missing?**

The `actor` dimension answers a different question. On the Claude API's beta endpoint `GET /v1/organizations/analytics/usage`, `actor` resolves to a user, service account or federated identity ahead of the key, so traffic sent with a key can be credited to someone else.

For per-key totals, use `group_by[]=api_key_id`. Then `group.api_key_id` holds the tagged ID (`apikey_...`) of the API key that authenticated the requests, whichever identity `actor` resolves to.

```
GET /v1/organizations/analytics/usage?starting_at=2026-03-01T00:00:00Z&group_by[]=api_key_id
```

Usage that no API key authenticated appears with a null `api_key_id`.